Schwab's alerts and its service-request status feed use Eastern Time for their dates, according to the Schwab read rules in Anthropic's Claude for Financial Advisors plugin. The end date defaults to now, and the rules tell Claude to leave it out, because an end date later than the present moment in Eastern Time is refused. The two differ in how far back they reach: alerts go back at most 18 months, and the status feed at most 90 days.